The permission mode of a Claude saved login decides how Claude uses the stored website credentials. Each login has its own mode, "Ask every time" (the default) or "Always allow," and you can change it later. Whichever you choose, Anthropic can see the site and your username, and Claude can stay signed in without asking again once it has signed in. Saved logins are in beta and rolling out gradually on Pro, Max, and Ultra plans in the US.